Where downloaded files are saved and which download paths the model gets to see are separate matters in the browser toolset (`browser_toolset_20260801`) of the Anthropic Python SDK. The save location is configured in your driver. Visibility to the model depends on `expose_download_paths=True`, and when that is set, the visible paths are limited by the `download_dir` parameter of `BetaLocalFilePolicy`. Passing `download_dir="/task/downloads"` therefore relocates no files, whether or not the flag is on.